Two skill files in one configuration can leave very different traces in Terraform state: a hash for one, the complete readable text for the other. With the beta Anthropic Terraform provider, the difference comes from how each `file` block of `anthropic_skill` is declared. Text written inline, as below, uses `content` and is saved in state in plain text. A file read from disk leaves just its hash, and the argument for that is `source`.

```hcl
file {
  path    = "my-skill/notes.md"
  content = "Stored in state as plain text."
}
```